LaTeX files are among the outputs that Claude can generate with file creation, the Claude app feature for producing and editing files directly. Claude can write LaTeX for mathematical proofs or for technical documentation, with proper formatting and equations included. This extends file creation beyond the spreadsheets, documents, presentations and PDFs that it also handles, and it suits writing in which equations have to be laid out correctly.